A support-tooling engineer wants his hosted agent to use fast mode and a chosen level of effort, but so far he has only typed a model name in the config.

The `model` field of a Claude Managed Agents agent accepts any Claude 4.5-family or later model in two forms. The string form is just `"claude-opus-5-5"`. The object form adds options:

```json
{"id":"claude-opus-5-5", "speed":"fast", "effort":"high"}
```

`speed` set to `"fast"` turns on fast mode, which is available on Opus 5.5, Opus 5 and Opus 4.8 only. `effort` takes `low`, `medium`, `high`, `xhigh` or `max`. A third option, `inference_geo`, takes `"us"` or `"global"`. All three are optional. The response stores the model as an object with defaults filled in: `speed: standard` and the model's own default `effort`.